A cloud thread's sandbox in a Claude Code project pauses between turns and resumes when the thread continues. If the sandbox can't be resumed, the thread continues from a fresh clone, so uncommitted changes can be lost. On long tasks, ask Claude to commit and push work in progress. A cloud thread is a cloud session Claude starts for a task in Projects, which is in public beta on Pro, Max, Ultra, Team, and Enterprise plans.